**Restricting a Claude managed agent to saved agents**

To allow only saved agents in spawned session threads or in workflow plans, a developer switches off on-the-fly agent definitions, which are permitted by default. Doing so brings a condition: the matching `predefined_agents` list can no longer be empty and needs one agent or more. The switch exists separately under `subagents` and under `workflows` in a `multiagent_20261001` configuration of Claude Managed Agents (beta Create Agent endpoint `POST /v1/agents`, header value `managed-agents-2026-04-01`), and its name is `inline_agents`.

```json
{
  "workflows": {
    "type": "enabled",
    "inline_agents": {"type": "disabled"},
    "predefined_agents": ["<agent-id>"]
  }
}
```